Every other Friday, a woman who runs a landscaping crew spends the morning getting her workers' pay ready. She would gladly hand off the preparation, yet she wants the final action to stay in her own hands. Claude for Small Business, Anthropic's set of connectors and ready-to-run workflows, is built that way for payroll. Anthropic says that some of its workflows stop short of the last step, and payroll is the example it gives: Claude stages payroll in Gusto, and the owner submits it. According to the partner statement on the Gusto integration, the prep includes confirming there is cash to cover the run, pulling the hours, and flagging anything off. The landscaper then reviews the staged run and submits it herself.